**My Python script lists our organization's batch rate limits and crashes on `', '.join(entry.models)`. Also, do I need my own paging loop?**

The crash comes from `entry.models` being null, as it is on a `batch` entry in Anthropic's Rate Limits API, so check it before joining. No paging loop is needed, because iterating the result fetches more pages automatically.

```python
client = anthropic.Anthropic()

rate_limits = client.organization.rate_limits.list(group_type="batch")

for entry in rate_limits:
    models = f" ({', '.join(entry.models)})" if entry.models else ""
    print(f"{entry.group.type}{models}")
    for limit in entry.limits:
        print(f"  {limit.type}: {limit.value}")
```

Every entry carries `entry.group.type`, `entry.models`, and `entry.limits`, whose items have a `type` and a `value`. The call needs Admin API credentials, and the default client reads the Admin API key from `ANTHROPIC_API_KEY`.